**My notes say Claude comes in Opus, Sonnet and Haiku, but they're old. What's the newest model in each line now?**

Your list is missing the Fable line. The latest models in these four lines are:

| Line | Latest model | Start here when you need |
| --- | --- | --- |
| Fable | Claude Fable 5.2 | The highest available capability |
| Opus | Claude Opus 5.6 | Complex agentic coding and enterprise work |
| Sonnet | Claude Sonnet 5.6 | Speed and capability for well-scoped coding, agent and enterprise workloads |
| Haiku | Claude Haiku 5.5 | The lowest latency and price |

The version numbers differ across lines, so don't assume one number covers them all. Claude Fable 5.2 (`claude-fable-5-2`) is Anthropic's most capable model open to all customers, while most workloads start with Claude Opus 5.6 (`claude-opus-5-6`).